Rows returned by `GET /v1/organizations/spend_limits/effective` pair two fields for each Claude Enterprise member: `amount`, which is the cap, and `period_to_date_spend`, which is what the member has spent so far in the period. Two values of `amount` carry special meanings. `null` says the member is unlimited. The string `"0"` says the member has included usage only, and a search for members near their cap should treat that member as already at-limit. The endpoint belongs to the Spend Limits API, which is not available to Claude Platform (Claude Console) organizations.